Every model call to the Claude API identifies its session, its agent, and its environment once self-hosted Claude Managed Agents runs a release after 0.15.0. The IDs for all three are included in the call. Operators who upgrade from 0.15.0 or earlier have one related cleanup task, because an old setting now prevents the server from starting. Delete it wherever you have it, as `inference.attribution` or as `CMA_INFERENCE__ATTRIBUTION`.